To attribute a Messages request, a Message Batches request or a token counting request on the Claude API to a particular customer, a platform adds a header that holds that customer's profile ID. The header is `anthropic-user-profile-id`, and its value is the `id` of a user profile (beta), such as one beginning `uprof_`. The profile records whoever the platform is serving, whether that is a person using the platform's product or a company buying resold Claude access from it.